**Q: I expected my custom tool's span to nest under the `anthropic.messages.create` span that asked for it. Where does it really go?**

It's a sibling of that span, not a child. The Messages tool runner is the Anthropic SDK helper that runs your tools and sends their results back to Claude. In an OpenTelemetry trace, its span holds the request client spans and your tool spans one after another:

```text
answer_question
  anthropic.messages.tool_runner
    anthropic.messages.create (client)
    anthropic.custom_tool_use get_weather
    anthropic.messages.create (client)
```

The root, `answer_question`, is a span that your application starts before calling the tool runner inside it. The first request ends when the model asks for `get_weather`, and the second carries the tool result.